The content-creation skill, part of the marketing plugin in Anthropic's knowledge-work-plugins GitHub repository, sets out a keyword strategy for each piece of marketing content. It advises picking one primary keyword and 2-3 secondary keywords. The primary keyword belongs in five places: the headline, the first paragraph, one subheading, the meta description and the URL slug. Secondary keywords are worked naturally into body copy and subheadings. The skill also warns: "Do not keyword-stuff — write for humans first".